A backend developer at a travel booking site notices that some of her project's requests to Claude on Google Cloud's Agent Platform name a user profile and some do not. She asks which of them fall under the encryption key set for the project.

The answer lies in the customer-managed encryption key (CMEK) control of the Claude API's beta Google-managed project Data Controls API. Its type, `BetaGoogleManagedProjectCMEKControl`, is either `BetaGoogleManagedProjectCMEKDisabled` or `BetaGoogleManagedProjectCMEKEnabled`. The control is the key in the customer's Google Cloud KMS that is set for each region.

It covers two groups of the project's requests: those that name no user profile, and those that name a user profile with no key of its own for the project. She sorts her traffic by checking whether a profile is named and whether that profile has its own key for the project.